**My plans tend to change at the last minute, so I care a lot about whether a room can be refunded, and I like knowing if breakfast comes with it. I think the Brek hotel plugin for Claude covers those terms and doesn't only deal with rates. Have I got that right?**

That matches what Brek's Claude marketplace listing says. Besides searching hotels and comparing rates, the Brek - Hotel Wholesale Booking plugin helps travelers review breakfast, refundability and cancellation terms. The listing names two related tasks as well: inspecting a property's details and comparing room offers. The booking itself, together with sign-in, payment and exact private prices, is completed on brek.com.